`thinking` blocks are content blocks that Claude Sonnet 5.6 can include in any Messages API response, and a tool-use loop must return them. When the code sends the conversation back with a tool's result, every `thinking` block travels along exactly as it was received. The rule makes no exception for empty blocks. Those are normal on Claude Sonnet 5.6, where a block by default holds a signature and no text.